The computer use tool, which gives Claude screenshot, mouse, and keyboard control of a desktop, has available (non-beta) status in the Messages API for one shared list of models on four platforms: the Claude API, Claude Models on Google Cloud (Anthropic managed), Claude Models on Google Cloud (Google managed), and Microsoft Foundry hosted on Anthropic. The list is Claude Fable 5.2, Mythos 5.2, Fable 5.1, Mythos 5.1, Fable 5, Mythos 5, Opus 5.6, Opus 5.5, Opus 5, Opus 4.8, Sonnet 5.6, Sonnet 5.5, Sonnet 5, and Haiku 5.5.